**Where the output of `mcp_resource_to_content` belongs**

What `mcp_resource_to_content` returns is a Claude API content block, so it sits inside a user message's `content` array next to other blocks, such as a text instruction. Its input is a resource read from a Model Context Protocol (MCP) server with `mcp_client.read_resource(uri=...)`. The function is part of the client-side MCP helpers in Anthropic's Python SDK, under `anthropic.lib.tools.mcp`. In this snippet, `client` is `AsyncAnthropic()` and `mcp_client` is an open MCP session.

```python
from anthropic.lib.tools.mcp import mcp_resource_to_content

resource = await mcp_client.read_resource(uri="file:///path/to/doc.txt")
response = await client.beta.messages.create(
    model="claude-opus-5-6",
    max_tokens=1024,
    messages=[
        {
            "role": "user",
            "content": [
                mcp_resource_to_content(resource),
                {"type": "text", "text": "Summarize this document"},
            ],
        }
    ],
)
```